**Finding out why a tunnel certificate wasn't renewed on its own**

A manual fix leaves the original cause in place. Certificates from the setup component of a Claude Enterprise MCP tunnel are meant to be handled by a renewal that runs every day, so track down what blocked it, or what blocked the run you started yourself. On Docker Compose, review the renewal schedule. On Helm, failed Jobs from the renewal CronJob have logs to read, and the egress policy has a rule to check, named `cert-renew`.